**ChIP-seq, Bisulfite-Seq, miRNA-Seq and Amplicon studies need manual setup**

A researcher reanalyzing a ChIP-seq, Bisulfite-Seq, miRNA-Seq or Amplicon study from GEO gets a pipeline suggestion but has to set that pipeline up manually, following the nf-core documentation. ChIP-seq data points to nf-core/chipseq and Bisulfite-Seq data to nf-core/methylseq, while miRNA-Seq maps to nf-core/smrnaseq and Amplicon to nf-core/ampliseq. These suggestions come from the nextflow-development skill of Anthropic's bio-research plugin, whose GEO/SRA acquisition guide lists the four with a support level of "Manual".